**A small example `marketplace.json` for Claude Code**

This `marketplace.json` defines a Claude Code plugin marketplace named `my-marketplace` with one plugin entry, and it belongs at `my-marketplace/.claude-plugin/marketplace.json`. It carries the required `name`, `owner` and `plugins` fields, the `name` and `source` that the entry needs, and a `description` for both the marketplace and the plugin.

```json
{
  "name": "my-marketplace",
  "description": "Plugins for my team",
  "owner": {
    "name": "Your Name"
  },
  "plugins": [
    {
      "name": "my-first-plugin",
      "source": "./plugins/my-first-plugin",
      "description": "A greeting plugin to learn the basics"
    }
  ]
}
```